**Evidence about a support prompt comes from running it**

Judging a Claude customer support prompt is difficult while it exists only as text in a file. Two activities reveal its quality: deploying it in a test production setting and putting it through evaluations. A modest chat application serves for the deployment. Anthropic's car insurance example combines the prompt with the Anthropic SDK for calls to the Claude API and a chat interface written in Python, using packages installed with:

```bash
pip install anthropic streamlit python-dotenv
```

The interface framework chosen for this test app is Streamlit.